Yuki, a platform engineer, works inside a slim Alpine Linux container. She asks Claude Code where a certain function is called, and the search comes back empty, though she can see the function in three files.

The likely cause is ripgrep, a search tool. Claude Code ships with its own bundled copy, so on most systems nothing has to be installed. That bundled binary can fail on Alpine and other musl systems, and the symptom is that Claude can't find files or that search returns nothing.

The fix has two parts: install a system copy, and tell Claude Code to use it in place of the bundled one.

```bash
apk add ripgrep
export USE_BUILTIN_RIPGREP=0
```

With `USE_BUILTIN_RIPGREP` set to `0`, Claude uses the ripgrep that Yuki installed.